Claude Desktop no longer opens on a lab manager's old workstation, so she can't start an export, and her new machine is waiting. With Claude Desktop on third-party (3P), her administrator can still move the data by copying her application-data directory and related folders to the same paths on the new device, provided the devices get their configuration from MDM or the Enterprise Admin Console.

A copy is also the right route in three other cases. One is when policies don't let users save their conversations and files to a zip file. Another is when `allowedOrganizationUuids` is set under `claudeAiImport`, which turns off import from a file. The third is when the user has more than 20 GB of data or 5,000,000 files to export, because an export then leaves out some files or stops. A copy needs the same platform, OS user name and home-directory path.